"We sent thousands of prompts yesterday and the AWS log shows none of them." The complaint comes from a developer whose real-estate site writes listing descriptions through Claude Platform on AWS, Anthropic's platform accessed through an AWS account. Workspace changes do show up in AWS CloudTrail, so logging is clearly on.

The cause is event classification. CloudTrail logs Management events by default, but inference is a Data event. On Claude Platform on AWS, Data events cover inference, batch, file, skill, model, user profile, and usage and cost report operations. Claude Managed Agents operations belong here too, except vault and webhook operations, which are Management events.

To see the listing-description calls, the developer must explicitly configure data event logging in CloudTrail. That configuration incurs additional CloudTrail charges, which the site should budget for before turning it on.